# An Owner's reference card for MCP tunnel CAs in Claude Enterprise

When an MCP tunnel uses your organization's own certificates, several steps need an Owner, meaning an Owner or Primary Owner in claude.ai. They concern the certificate authority (CA) that issues the tunnel's server certificate.

**Where to work.** Open **Organization settings > Tunnels** at https://claude.ai/admin-settings/tunnels and select the tunnel's page.

**Request: "Please add our CA."** Expect to receive `ca.crt` and not the CA key, which is kept secret. The file should come from a CA that is dedicated to this tunnel and meets the CA certificate requirements, and the operator needs OpenSSL 3 for their side of the task. Add the file with **Add certificate**. This must happen before anyone deploys a server certificate from that CA, because requests fail unless the CA is active on the tunnel.

**Right after adding.** Copy the full fingerprint from the new row so that it can be compared with the SHA-256 fingerprint that the operator printed from `ca.crt`. On a mismatch, revoke only the new row and add the file again. Revoking a CA that is in use makes requests fail.

**Request: "Is our CA still active?"** Operators ask this when they check a server certificate, because their OpenSSL commands compare local files only. They can omit the question solely when the CA was added earlier in the same task. Look for their fingerprint under **Certificates**:

- If the CA is active, the operator goes on to the OpenSSL check.
- If it was never added, add it.
- If it was revoked or has expired, it has to be replaced.